**Four skills compared: Email Template Design – Automations.app**

The Claude marketplace plugin Email Template Design – Automations.app groups its work on HTML email templates into named skills. The four below differ in what they do and in what their descriptions say they cover.

| Skill | Action | Coverage |
|---|---|---|
| `email-template-blocks` | Designs portable HTML email template blocks and reusable modules | Headers, heroes, buttons, feature rows, dividers, footer variants |
| `edit-reusable-email-template` | Revises an existing HTML email template or an owned mockup | Preserves approved copy, links, brand and reusable blocks |
| `accessible-email-template` | Improves template accessibility | Logical reading order, headings, alt text, contrast, dark mode, usable links and buttons |
| `email-template-export` | Packages templates | HTML email templates, plain text, token mappings, asset inventory, instructions for reuse or custom HTML import |

Several subjects turn up in more than one row, treated from different sides.

Reusable blocks, the sections of an email that can be used again, appear twice. The blocks skill designs them, and the edit skill preserves them when a template is revised.

Buttons also appear twice. For `email-template-blocks` a button is a module to design, whereas for `accessible-email-template` the concern is whether buttons are usable.

Links are shared between editing and accessibility. The edit skill lists links among the things it keeps during a revision, and the accessibility skill works on their usability, together with matters such as alt text, the written description of an image.

Export stands apart because its job is packaging. Beyond the HTML itself, `email-template-export` adds plain text, the token mappings, an inventory of assets and instructions for reusing the templates or importing them as custom HTML.